A school-lunch ordering service written in Java runs on EC2. Its developer wants Claude to write menu blurbs through Claude Platform on AWS, and would prefer not to hard-code a region, since the instance already knows where it runs.

The Anthropic Java SDK reaches the platform through `AwsBackend`, which is in beta and needs two dependencies in Gradle or Maven. In Gradle:

```kotlin
implementation("com.anthropic:anthropic-java:3.27.0")
implementation("com.anthropic:anthropic-java-aws:3.27.0")
```

For the region, the developer calls `AwsBackend.fromEnv()`. Only that call makes the Java SDK read the environment. It follows the default AWS Region provider chain, which checks the AWS config file and EC2 instance metadata as well. Without `fromEnv()`, the region has to be set with `.region()`, because an exported `AWS_REGION` is not read.